**`deployment_id` (query parameter of List Deployment Runs)**

`deployment_id` is an optional string parameter on `GET /v1/deployment_runs`, part of Managed Agents (beta) in the Claude API. It narrows the list to runs from one specific deployment. Without it, the response spans every deployment in the workspace. An ID that matches no deployment does not produce an error: the API answers with status 200 and an empty `data` array.

```bash
curl "https://api.anthropic.com/v1/deployment_runs?deployment_id=$DEPLOYMENT_ID" \
    -H 'anthropic-version: 2026-10-21' \
    -H 'anthropic-beta: managed-agents-2026-04-01' \
    -H "Authorization: Bearer $ANTHROPIC_API_KEY"
```